`/fork` changed meaning in Claude Code v2.1.212. Run in an interactive session, it began copying the conversation into a new background session while the original kept running. Its earlier job, creating a forked subagent, moved to the `/subtask` command. One exception applied: with agent view turned off, `/fork` kept the forked-subagent behavior. Agent view is the research-preview screen for background sessions, opened with `claude agents`.